**Working on a build server where file transfer is switched off**

Priya maintains firmware on an old Linux build server whose administrator disabled SFTP years ago. She wants Claude to edit and compile code there. An SSH remote session in Claude Desktop fits: the app runs a remote server and the Claude Code engine on the host, and such a session can start on a Linux or macOS host where SFTP is off or broken.

Her laptop needs Claude Desktop 3.1623.0 or later, and it must connect with the OpenSSH client, because the app's built-in SSH client needs SFTP. The server needs a POSIX shell with `sh` and the standard Unix tools, a Base64 decoder (`base64` or `openssl`), and a SHA-256 tool (`sha256sum`, `shasum`, or `openssl`). Setup fails without these. Some features, such as file attachments, stay off without SFTP.